The Create, List and Update actions for environments, vaults and memory stores follow one pattern in AWS IAM on Claude Platform on AWS (prefix `aws-external-anthropic`). Create authorizes `POST` on the collection route, List authorizes `GET` on the collection route, and Update authorizes `POST` on a single item's `/{id}` route.

| Collection | `POST` | `GET` | `POST` to `/{id}` |
| --- | --- | --- | --- |
| `/v1/environments` | `CreateEnvironment` | `ListEnvironments` | `UpdateEnvironment` |
| `/v1/vaults` | `CreateVault` | `ListVaults` | `UpdateVault` |
| `/v1/memory_stores` | `CreateMemoryStore` | `ListMemoryStores` | `UpdateMemoryStore` |